Real performance numbers come first, and changes to budget and targeting, along with pausing or resuming, come after. That sequence is how the Claude marketplace listing for the AdWhispr Ads & Marketing Agent plugin describes reviewing, managing and optimizing a user's own ad campaigns. The included item that carries out this work is campaign-review.